**Comparing Three Ways to Look Back in Cowork Memory**

The Claude marketplace lists Cowork Memory as a plugin that keeps persistent memory from one Cowork session to the next. Its listing says that past decisions, file changes, insights and errors are recalled automatically, so that users never lose context between sessions. Three of the plugin's skills deal with what has been stored, and each one handles it in a different way.

**mem-search finds things.** This skill searches persistent memory, and it offers two methods: keyword search and semantic search, which the listing labels TF-IDF. It suits questions such as "do we have any notes on X", "did we decide anything about Z" or "search memory for".

**knowledge-agent answers questions.** This skill treats accumulated project memory as a knowledge base and answers from it. Typical questions are "why did we choose X", "what's our approach to Y" and "explain how our auth works".

**timeline-report orders events.** This skill generates a chronological report of what happened across sessions. It is meant for requests such as "what have we done this week", "give me a history", "summarize what happened" or "what changed recently".

The difference lies in the job performed. A search through memory is the work of mem-search, an answer drawn from project memory is the work of knowledge-agent, and a report in time order is the work of timeline-report. One phrasing overlaps: the listing gives "what do we know about Y" as an example for mem-search and "what do we know about Z" as an example for knowledge-agent.